Snowflake, SQL Server, Postgres, MySQL, Oracle and BigQuery are the databases for which the Celigo plugin for Claude can write the SQL used in a Celigo RDBMS export or import, RDBMS meaning relational database management system. The SQL is written in the right dialect and with Handlebars. The slash command that does this work is:

```
/celigo-sql
```